**Q: There's a `skills/_staged/` folder in my commerce-agents project. I'm guessing the agent doesn't load what's in there?**

That's right. In a project built on `anthropics/commerce-agents`, the flows outside the v1 index, meaning the ones left out of the first release, are parked under `skills/_staged/`. The arrangement works because `load_skills`, defined in `commerce-common/commerce_common/skills.py`, reads only the direct children of the skills directory, and a flow nested one level deeper isn't picked up. Under `/scaffold-commerce-agent`, a smaller v1 copies all five of the role's flows and indexes a subset. When you want a parked flow, the commerce-builder plugin's `/add-commerce-flow` command moves it back up into the skills directory.